A podcast network summarises thousands of episode transcripts each month with Claude Sonnet 5.5. Its cost spreadsheet multiplies tokens by $2 per million for input and $10 per million for output, and has no columns for overnight bulk jobs or for reused instructions.

The missing figures are on the Claude Platform Pricing page, https://platform.claude.com/docs/en/about-claude/pricing. It carries the full price list for Claude models, batch discounts and prompt caching rates included.

For Claude Sonnet 5.5, Batch API requests get a 50% discount on input and output. A 5m cache write costs $2.50 per million tokens, a 1h cache write $4, and a cache read $0.10, which is 5% of the base input price. That percentage differs by model: Claude Fable 5.2 reads from cache at 2.5%, for instance. If the network compares models, it should look up each one's rate on the Pricing page.